**Q: I'm setting up two subagents in the Claude Agent SDK, one that reviews code and one that runs the test suite. Should they get the same tools?**

Give them different lists. The `tools` field restricts what a subagent (a separate agent instance spawned by the main agent) can do. The reviewer needs only read access, so `["Read", "Grep", "Glob"]` makes it read-only. The test runner has to execute test commands, which requires Bash, so it gets `["Bash", "Read", "Grep"]`.

In TypeScript, inside the `query()` options:

```typescript
agents: {
  "code-reviewer": {
    description: "Expert code review specialist. Use for quality, security, and maintainability reviews.",
    prompt: "You are a code review specialist.",
    tools: ["Read", "Grep", "Glob"]
  },
  "test-runner": {
    description: "Runs and analyzes test suites. Use for test execution and coverage analysis.",
    prompt: "You are a test execution specialist.",
    tools: ["Bash", "Read", "Grep"]
  }
}
```

The Python SDK takes the same arrays in `AgentDefinition(tools=...)`.